**The built-in GitHub connector and project files in Claude Desktop**

The built-in GitHub connector gained a project use in Claude Desktop v20.12914.0 (2026-12-31): users of third-party (3P) deployments could add files from a GitHub repository to a project on their computer. Two conditions applied. The organization had to provide the built-in GitHub connector, and `projectCoordinatorEnabled` had to be off. After files were added, Sync now got the newest version.